**My agent has both the browser toolset and a shell tool. Handy to let the shell open whatever the browser saves, no?**

Avoid that arrangement. For downloads made through the browser toolset (Anthropic Python and TypeScript SDKs, beta), keep the download directory out of reach of the other tools Claude can call, and a shell or a file tool is exactly that kind of tool. Prepare the directory like this:

- Create it yourself, with mode `0700`.
- Mount it with `noexec,nosuid,nodev`.

A downloaded file also shouldn't be read into the conversation or run automatically. Wait until a person has decided that it should be, and only then open it or execute it.